How much harm a malicious Agent Skill can do depends on what Claude can reach while running it; leaked data, unauthorized access to systems and other security risks are all possible. So when a Skill of unknown or untrusted origin cannot be avoided, reading `SKILL.md` alone is too little. Scripts, images and remaining resources need review as well, with an eye for surprising network calls, odd file access and actions the Skill never advertised. That review, done with extreme caution before first use, is the thorough audit.